An empty record of Anthropic personnel access shortly after enabling Enterprise Frontier Safeguards (EFS) proves little, because recording might not happen during a window of up to 2 hours. A longer-lasting shortfall affects a Claude Platform workspace that was carrying traffic when EFS was added, where certain requests may go uncovered until they're no longer kept. Both limits belong to Access Transparency, the feature that EFS switches on to record personnel access to covered data.